**Q: I'm new to tagging in the Claude API's beta Organization API and one of my values keeps bouncing. What makes a tag value acceptable, and how do I clear one?**

A rejected tag value produces the `invalid_tag_value` error with HTTP status 400. A valid value is a string that meets all of these conditions:

- It is 1 to 256 characters long.
- It has no leading or trailing whitespace.
- It has no `anthropic:` prefix in any letter case, so `Anthropic:` is refused too.
- It contains no control, line-break, invisible or blank-looking characters.

An empty string falls below the one-character minimum, so it is invalid. A project's tags also accept `null`, which removes a key's value.